# Predicting the name of a Claude request span

To find the OpenTelemetry spans for a particular Claude API call, derive their name from the API method. Take the method's path as listed in the API reference, write dots where the path has slashes, drop `beta`, and put `anthropic.` in front. Consider this Anthropic SDK call, which sends session events:

```
client.beta.sessions.events.send()
```

Although the call goes through `beta`, that word is not part of the span name. The request's spans are named `anthropic.sessions.events.send`.